**Q: What does Anthropic's `k12-lesson-plan-creation` skill actually make, and who is it for?**

It is an agent skill in Anthropic's GitHub repository anthropics/k12-teacher-skills, which holds the skills included with Claude for Teachers. The skill produces three things: a teacher-ready lesson plan aligned to standards, materials for students to use, and an observation template for the teacher.

Its intended user is a K-12 teacher who needs a lesson built from scratch in one of four subjects: math, ELA (English language arts), science or social studies. A fifth-grade teacher who has to teach long division and has no lesson yet is a typical case.